**How to check Sections 10.10 to 10.13 of a protocol drafted with Anthropic's clinical-trial-protocol skill**

These steps compare a generated draft with the instructions in `04-protocol-operations.md`, the operations step of the clinical-trial-protocol skill in Anthropic's anthropics/healthcare GitHub repository.

1. **Confirm that all four subsections are present.** Claude is told to write 10.10 Protocol Deviations in 30 lines, 10.11 Publication and Data Sharing Policy in 40 lines, 10.12 Conflict of Interest Policy in 30 lines, and 10.13 Additional Considerations in 20-40 lines.

2. **Verify the disclosable interests in 10.12.** Four should appear: compensation in which any payment is tied to study outcome, a proprietary interest in the product (patent, trademark, copyright, licensing), equity in the sponsor, and significant payments of other sorts. The equity threshold is an amount exceeding $50,000. The threshold for other payments is an amount exceeding $25,000 annually, for services not directly related to the study.

3. **Look for study-specific detail in 10.13.** Operational matters not covered elsewhere belong here, for example biospecimen handling, imaging core lab procedures or centralized assessments.

4. **Check equipment and facility needs.** The skill's sample wording is "Sites must have capability for 24-hour monitoring for first infusion".

5. **Decide whether emergency procedures apply.** If they do, 10.13 should give 24/7 study team contact information, emergency unblinding procedures and the management of intervention-related medical emergencies.

6. **Treat the result as a draft.** Protocols from this skill are preliminary only and do not constitute FDA or institutional review board (IRB) determination or approval.